**Q: Reading the Claude Cookbook multi-document notebook, I noticed `VectorStoreIndex.from_documents` is called with no model arguments. Where are the LLM, embedder and chunk size configured?**

They're assigned on LlamaIndex's `Settings` object, before any index is built. The "Multi-document agents" recipe (published March 2, 2024) does it in Python as follows:

```python
from llama_index.embeddings.huggingface import HuggingFaceEmbedding
from llama_index.llms.anthropic import Anthropic
from llama_index.core import Settings

llm = Anthropic(model="claude-opus-5-5")
embed_model = HuggingFaceEmbedding(model_name="BAAI/bge-base-en-v1.5")

Settings.llm = llm
Settings.embed_model = embed_model
Settings.chunk_size = 512
```

`Settings.llm` holds Claude Opus 5.5, `Settings.embed_model` holds the Hugging Face embedding model `BAAI/bge-base-en-v1.5`, and `Settings.chunk_size` is `512`. `Settings` is imported from `llama_index.core`.